A beekeeping supply shop wants an agent that answers customers' questions about hive equipment. Its developer pays for Claude Max and has been setting aside extra cash each month, assuming that API calls need separate funding from the first request.

The subscription already carries a budget for this. Claude Max, Ultra, and Team plans include monthly credits for the Claude API, meant for building and running your own applications and agents. They are claimed by linking an organization in the Claude Console (platform.claude.com) to the plan. From then on, credits arrive in that organization each billing cycle, or monthly on an annual plan. On Max the amount is $100 USD.

The agent has to call Claude through the Claude API in the linked organization. The credits aren't available on any cloud platform, even one used with the Claude Console.